`client.beta.sessions.events.send` is the Python SDK method that sends events to an existing Claude Managed Agents (beta) session. It takes the session ID and an `events` list. Sending a `user.message` event, whose `content` is a list containing a text block, delegates a task and starts work in a session that was created without `initial_events`.

```python
client.beta.sessions.events.send(
    session.id,
    events=[
        {
            "type": "user.message",
            "content": [
                {"type": "text", "text": "List the files in the working directory."}
            ],
        },
    ],
)
```